**Q: I heard auto mode was spreading beyond Claude Code to the other Claude apps. Did Anthropic really say that?**

It did. In an update dated October 22, 2026, Anthropic said auto mode would roll out the following week as the default for new sessions in most Claude apps on Pro, Max, and Team plans. The update described how it works: Claude no longer asks you to approve each action, and an automated check reviews them. Safe actions go ahead, and risky ones are blocked while Claude looks for another route. Enterprise customers were addressed separately. Anthropic said Enterprise admins would get an email before auto mode became the default for their organizations.